# Questions and answers: who handled a spend limit increase request, and who is told

These answers apply to spend limit increase requests in the Claude API's beta organization endpoints. Such a request is a member's ask for a higher per-user spending cap.

**Does the member hear about an approval?**
Yes. After a call to the Approve Spend Limit Increase Request endpoint, Anthropic sends the requester an email. To approve without that email, set the optional boolean `suppress_notification` in the body:

```json
{
  "amount": "50000",
  "suppress_notification": true
}
```

**Can `resolution` show that the approval came through the API?**
Not by itself. The value `type: "decision"` is shared by every resolution that was not an automatic approval: approve or deny API calls, an admin's action in claude.ai, and actions by Anthropic.

**What does a `null` `resolution` mean?**
The request is still pending.

**Where is the approver recorded?**
The `resolved_by` field names whoever approved or denied the request. It holds one of two kinds of actor, either a user in the organization or a scoped Admin API key that acted on behalf of the organization. The field can also be `null`.

**Why does the resolving user have no name or email?**
Both `name` and `email_address` are null when that account is unavailable or has been deleted. The `deleted` flag separates the two cases, because it is true only when the account was deleted. Null contact details with `deleted` set to false point to an unavailable account.